**Q: I thought the MCP tunnel compromise procedure was only for leaked keys and tokens. We found malware on a host that runs two tunnel installs, but can't show that any secret left the box. Does it apply?**

**A:** It does. In Claude Enterprise, suspecting an intruder counts as an MCP tunnel compromise without any confirmed leak. That covers an intruder in a cluster or host that runs the tunnel stack, and also one in an Owner's account or session. With a suspect cluster or host, the scope is every tunnel that has an install there, so carry out the response for each tunnel installed on that machine. When only an Owner's account is suspect, you check each tunnel first and archive only one with an unknown certificate or token.